A request like "take screenshot" or "move mouse" from Claude is abstract, and some code has to make it happen on the virtual desktop. In a computer use setup on the Claude API, that translating code is called the tool implementations. A second job remains: passing each action from Claude into the environment and carrying screenshots and command outputs back to Claude. The program responsible for that exchange is the agent loop.